Change control is one of the items that Anthropic's Enterprise AI Transformation Guide for Life Sciences tells organizations to build in from the start. It belongs to the guide's advice on Good Practice (GxP) expectations and 21 CFR Part 11, which covers electronic records and signatures. Under change control, modifications are documented and reviewed before they reach a regulated environment. The guide lists it alongside risk-appropriate validation, tamper-evident audit trails and data integrity.